**Can I run Anthropic's Docker Compose files for the MCP tunnel as they are and call the security work done?**

No. The files documented for the Claude Enterprise MCP tunnel stack (the `.env` file, `docker-compose.yaml` and the config files) make up a reference deployment. They give you a starting layout for running the stack's proxy and tunnel client on a Linux host, with hardening settings such as a read-only filesystem and dropped capabilities. Adapting that layout to your organization's security requirements is your responsibility as the engineer who deploys it. Review the files against whatever rules your organization applies and change them where those rules call for it.